**Choosing a dependable OneLogin field for Claude's email match**

Blank values and non-email values both undermine the email match that Claude relies on. Custom user fields, which each organization defines for itself, may be empty for certain people. Username may carry an employee ID or a short name. An Enterprise plan or Console organization that provisions with SCIM through OneLogin avoids both problems by feeding SCIM and SAML from the one field built for a valid address, the standard Email field.